**Q: No SDK, just a shell script with cURL. Where does the access token come from for Claude on Google's Agent Platform?**

**A:** The gcloud CLI can print one. For cURL requests to Claude Models on Google Cloud (Google managed), sign in first and then ask for the token:

```bash
gcloud auth login
gcloud auth print-access-token
```

Running `gcloud init` works in place of the first line. The order matters because `gcloud auth print-access-token` draws on the gcloud CLI's own login, so the CLI has to be signed in before the command can give you a token.

The Anthropic SDK takes a different route: its client uses Application Default Credentials, which might require `gcloud auth application-default login`. For the cURL token, use `gcloud auth login` or `gcloud init`.